**Q: Do docs PRs count for anything in MCP, or is advancement only for people who write code?**

Documentation counts. The Model Context Protocol project's contributor ladder, defined in SEP-2148 (created 2026-01-15, status Final), recognizes documentation as its own pathway to advancement, next to code, specification work, community building, and quality and security work.

The documentation pathway covers user guides and tutorials, API documentation, architecture documentation, and keeping content current. That last item means that updating an outdated page is recognized work, not only writing a new one. When you nominate yourself or a sponsor nominates you for a role, the nomination issue includes links to contributions that demonstrate the requirements, so keep links to your documentation work.